Users of the closed Claude Science desktop app got a review after responses without asking for one, unless they were on the Pro plan. Getting a review in Claude Science in Claude takes an action from you: open the chat's activity panel and run the Reviewer from there. The other route is to turn on auto-review, at the cost of drawing down your usage faster.